**Computer use and browser use: where each property is set**

The computer use and browser use tools in the Claude API are client toolsets. Each takes one entry in `tools`, has no `name`, and declares a fixed set of member tools. Optional properties are split between two levels:

| Property | Where it is set |
| --- | --- |
| `cache_control` | On the toolset entry |
| `allowed_callers` | On the toolset entry |
| `defer_loading` | For each member tool |